# Reading Auto mode check lines in the Claude Desktop diagnostic report

When Claude Desktop runs through an LLM gateway, the model provider normally reviews the actions Claude takes in Auto mode. Its decision on an action is a verdict. The diagnostic report records whether a session requested the review and what came of it.

The report is produced under **Help > Troubleshooting > Generate Diagnostic Report**, and **Export to file** saves it as a `.zip`. An administrator should export it immediately after a test. The relevant file is `cli-diagnostics-log.txt`, and the relevant lines have the `event` value `cli_api_auto_mode_server_check`. Because every session on the device logs to this file, only lines with a `timestamp` after the UTC time noted at the start of the test belong to it.

Each line's `data` contains a `state` and a `switch`, and some lines add a `reason`. A `requested` line shows that the session asked for the review, and the lines that follow give the outcome. Two limits apply. A session writes any given kind of line just once, so every test needs a fresh session, and only streamed responses are covered.

A `verdict` line confirms that the gateway passes the review through. If a `no_verdict` line accompanies it, the administrator handles that line's reason first, then repeats the test for each model users can select.

The absence of any such line means the session recorded nothing about the review. The administrator first confirms that the session ran in **Auto** mode and then updates Claude Desktop. An unfamiliar line that no lookup table covers, or a fix that doesn't help, calls for sharing the report with the organization's Anthropic representative.